Only text blocks reach the terminal in the Ruby quickstart for the Claude API, thanks to a class check on every content block of the Messages API response. Ruby's `is_a?` performs the check, and `block.text` is read when it succeeds. Watch the module name in the Anthropic Ruby SDK: model constants such as `CLAUDE_OPUS_5_6` live under the singular `Anthropic::Model`, whereas the text block class uses the plural and is written `Anthropic::Models::TextBlock`.

```ruby
message.content.each do |block|
  puts block.text if block.is_a?(Anthropic::Models::TextBlock)
end
```